Study Design Recommendations is one heading in the research summary template of the clinical-trial-protocol skill, which Anthropic publishes in the anthropics/healthcare GitHub repository. It holds four fields:

```markdown
## Study Design Recommendations
- **Suggested Study Type:** [RCT, single-arm, etc.]
- **Phase Recommendation:** [Phase 1, 2, 3, etc.]
- **Primary Endpoint Suggestions:** [Based on similar trials]
- **Sample Size Considerations:** [Preliminary thoughts]
```

The endpoint suggestions rest on similar trials, and the sample size entry is preliminary at this stage of Research Only mode.